**I'm parsing `group_visibility_updated` events. What values can appear inside `policies`?**

In the Compliance API feed (`GET /v1/compliance/activities`), the `policies` array of a `group_visibility_updated` activity holds an RBAC group's visibility policy after an update. Every entry pairs two fields. `visibility_type` is the visibility facet that the entry grants, and it is one of `"discover"`, `"share_with"`, `"view_members"` or `"unspecified"`. `audience` says who receives that facet: `"everyone"`, `"members"`, `"none"` or `"unspecified"`. An entry granting the `view_members` facet to the `members` audience looks like this:

```json
{ "audience": "members", "visibility_type": "view_members" }
```

Note that `"unspecified"` is a possible value for both fields, so your parser should accept it in either place.